**We declare a plugin marketplace through managed `extraKnownMarketplaces`. What does Claude Code do if someone already has that name from another source?**

Claude Code 2.1.321 tightened this. A name declared in managed `extraKnownMarketplaces` can't be added from another source, an entry from elsewhere is hidden, and plugins that the declared marketplace lists are reinstalled from it.

When the declared marketplace takes over from an undeclared source, earlier material is set aside on two schedules. Saved data is set aside for `cleanupPeriodDays`. Options and secrets are set aside until this command is run:

```
claude plugin restore-set-aside
```